`"repository_owner": "your-org"`, listed under `claims` in a federation rule, pins the GitHub owner explicitly. In Workload Identity Federation (WIF) between GitHub Actions and the Claude API, it serves as a defense-in-depth check against edge cases in parsing the `sub` claim, and it sits beside `subject_prefix` in the `match` block.

```json
"match": {
  "subject_prefix": "repo:your-org/your-repo:ref:refs/heads/main",
  "audience": "https://api.anthropic.com",
  "claims": { "repository_owner": "your-org" }
}
```